**Q: I'm drafting next year's lab budget. My understanding is that Anthropic hasn't fixed what we'll pay for the Claude Team plan for scientists after the first year, and that we'll get a warning first. Is that correct?**

That is correct on both points. The promotional pricing on the Claude Team plan for scientists, with free Standard seats and Premium seats at $15 per month, runs for 12 months from sign-up. After those 12 months, seats renew at the then-current price for the plan, meaning whatever the plan costs at the time of renewal. Anthropic says that it will notify admins before the renewal happens, so the notice goes to whoever administers your group's plan.